A data analyst has set up a nightly sync and doesn't want to wait until midnight to learn whether it works. His first attempt to trigger it by hand returned a 405.

Claude Managed Agents allows a manual run of a scheduled deployment, which creates a session immediately. The 405 came from curl, which defaults to GET when it has no body. The working call has an explicit `-X POST` and an empty JSON body:

```bash
curl -X POST -d '{}' "$BASE/deployments/$DEPLOYMENT_ID/run?beta=true" "${H[@]}"
```

`BASE` is `https://api.anthropic.com/v1` and `H` holds the request headers. He can check run history at `GET /v1/deployment_runs?deployment_id=...&has_error=true`. To stop the schedule while he fixes something, restart it, or retire it, he sends `POST /v1/deployments/$DEPLOYMENT_ID/{pause|unpause|archive}?beta=true` with the action he needs.